An enabled `advisor` object in Claude Managed Agents (beta) is written as `{"type": "enabled", "model": "<model id>"}` and sits inside the agent's `multiagent` block. Its `type` switches the advisor on, and its `model` names the model that the session's primary thread consults mid-turn for strategic guidance. The object has exactly these two fields and no optional extras. With Claude Opus 5.6 as the advisor, it reads:

```json
"advisor": {"type": "enabled", "model": "claude-opus-5-6"}
```